Two extracted archives sit on the laptop of an engineer who runs a shipping port's berth-scheduling agent on Kubernetes: the release that's installed, and a later one downloaded out of curiosity. A single setting has to change, and either directory looks usable.

For self-hosted Claude Managed Agents, only the installed release's archive is right for a settings change. From its top directory, run this with every values file and `--set` value that the servers use now:

```bash
helm upgrade cma-server kubernetes/server/chart --namespace cma-server --wait
```

The later archive is risky because a chart deploys the image of its own release, unless the values set `image.tag` or `image.reference`. Running the command from the newer directory can therefore upgrade both the servers and the database, skipping the backup that a proper upgrade calls for. After the Helm command, the servers still need a restart and a status check.